`ZOOM_SDK_KEY` and `ZOOM_SDK_SECRET` are the `.env` keys that the Zoom plugin's environment variables hub associates with the Meeting SDK or SDK-based products. The hub is the cross-product variable reference in the Zoom plugin for Claude, part of anthropics/knowledge-work-plugins. According to it, both values are found at Zoom Marketplace -> SDK app credentials.